# Glossary: identifiers you will meet around the MCP connector

The MCP connector (beta) lets Claude's Messages API call tools on remote Model Context Protocol servers without a separate MCP client. These strings appear in its requests, headers and errors.

**`mcp_servers`**: The request parameter that lists remote MCP servers. It is accepted in Messages API requests and in Message Batches API requests. An MCP tool call made through a batch is priced the same as one in a regular Messages API request.

**`mcp-client-2025-04-04`**: The beta header of the deprecated connector version, in which tool configuration was part of the MCP server definition.

**`mcp-client-2025-11-20`**: The beta header to switch to when leaving `mcp-client-2025-04-04`. Changing the header is one part of the move. The other is relocating tool configuration out of the server definition.

**MCPToolset (`"type": "mcp_toolset"`)**: An object in the request's `tools` array that holds the tool configuration for a server named by `mcp_server_name`. The pattern is more flexible than the deprecated one, since it supports allowlisting tools, denylisting tools and configuring tools individually. With no `default_config` or `configs`, all of the server's tools are enabled:

```json
{
  "type": "mcp_toolset",
  "mcp_server_name": "example-mcp"
}
```

**`organization_mcp_servers_disabled`**: The error code returned when a Messages API request includes `mcp_servers` and the organization's **Allow access to the MCP connector** setting is off. An organization admin controls that setting, which is available only on the Claude API, Claude Platform on AWS, and Claude Models on Google Cloud (Anthropic managed).

**`errored`**: The result given to each batch request containing `mcp_servers` when that same setting is off.